A nonprofit program manager already gets drafts quickly from AI tools, but her real trouble comes earlier, when a problem is still fuzzy and she suspects her reasoning has holes. Kate Hostetler, Senior Product Marketing Manager at Miro, described a use of Claude Cowork that speaks to this. In a Q&A with Anthropic, she said she expected "an output machine" for drafts, dashboards and briefs, and that Cowork does all of that. What surprised her was how much of the real use is thinking, not producing. Her method is to talk through half-formed problems with Cowork and have it pressure-test her logic, flag what she is missing, and push back instead of just agreeing. She called it a thought partner for the messy, upstream part of the work.